Effort, the Claude API parameter with levels from `low` to `max`, acts on thinking volume in Claude Opus 5 and leaves visible response length outside its reliable control. Moving from `high` to `low` may therefore not produce a shorter answer. To set the length of what Claude Opus 5 writes, say so in the prompt, for example by asking for a summary in three sentences.